Claude Fable 5.2 (`claude-fable-5-2`) enforces the history-editing check for every account. This check concerns edits to earlier conversation turns, which invalidate thinking blocks. Universal enforcement is a breaking change from Claude Fable 5.1, where edited history might or might not get a 400. Thinking blocks from Claude Fable 5.2 are also tied to an account: they work only in the account that produced them or in one linked to it.